**Can a Lindy agent act as an executive assistant? Has anyone actually used it that way?**

Yes, executive assistants are one of the three main categories of Claude-powered agents on Lindy's automation platform. Anthropic's Lindy case study cites one executive founder who used Lindy to prep daily briefings and manage calendar conflicts. The founder described the experience by saying, "It feels like I'm delegating to a real team member." According to the case study, handing off this work allowed the founder to spend more time on vision, strategy and team development.